A theater company wants Managed Agents to run its costume-inventory assistant, which should weigh each storage lookup before deciding on the next. The company has accounts on several clouds and needs to know where this works.

The reasoning between tool calls is interleaved thinking, which is always on in Managed Agents. It is listed for Managed Agents on three platforms: the Claude API, Claude Platform on AWS and Claude Models on Google Cloud (Anthropic managed). On each, the Managed Agents models match those with available status, not beta, in that platform's Messages API. Claude Opus 5.6 qualifies on all three, for instance, while the beta models Claude Opus 4.5 and Claude Haiku 4.5 are not listed for Managed Agents.

Amazon Bedrock and Amazon Bedrock (bedrock-runtime) list interleaved thinking only for the Messages API, so on those two the assistant would be built with that API.